**Credentials for a private Claude Code marketplace**

An owner can't ship git credentials inside a plugin catalog, as `marketplace.json` offers nowhere to store a git token. Whether a user can reach a marketplace or plugin hosted in git is decided by the git setup on that user's machine. Plugins distributed from an `archive` source have another route, where the entry provides headers for the download. Claude Code keeps authentication names such as `Authorization` there and drops routing and identity names such as `Host` and `Cookie`. The entry fields are `headers` and `headersHelper`.